Authorizing the call, identifying the Bundle, and making its rules apply in the right places are separate setup steps when you manage Claude Tag host rules (domain entries) with the beta Claude Tag API for Claude Enterprise organizations. On top of the API's own prerequisites, attach the Bundle to every channel or workspace that its entries should govern, and find its `capp_` ID. For authorization, put an Enterprise Admin API key in `ANTHROPIC_API_KEY`; reading takes the `read:claude_tag` scope, and making changes takes `write:claude_tag`.